**Q: We share one helper, `stop_reason == "refusal"`, between our Messages API service and a new Claude Managed Agents service. It catches refusals in the first and never in the second. Why?**

The marker sits in a different place in each product. A Messages API refusal is a 200 response with `stop_reason: "refusal"`, so comparing the field to that string works. In Claude Managed Agents, you read the marker from the `type` field inside `stop_reason` on the `session.status_idle` event. You also check `stop_details.type`, since either field can be the only sign. Give each service its own check, shown here in Python on parsed JSON:

```python
# Messages API response
refused = message["stop_reason"] == "refusal"

# Claude Managed Agents session.status_idle event
reason = event.get("stop_reason") or {}
details = event.get("stop_details") or {}
refused = reason.get("type") == "refusal" or details.get("type") == "refusal"
```